**Q: How specific is a Claude Security plugin finding supposed to be?**

The report spec of the Claude Security plugin for Claude Code sets the bar with a made-up SQL injection. It rejects "The code may be vulnerable to SQL injection. Consider using parameterized queries as a best practice."

The accepted version states the impact: any unauthenticated caller of `GET /users?name=` can read every row of the `users` table. It gives the location, `api/app.py:3` in `get_user`, with CWE-89. It traces `name` from the query string in `handlers.py:41` into the SQL string via `%`, and explains that `validate_name` in `handlers.py:38` checks length only. It ends with a concrete exploit:

```
GET /users?name=' OR '1'='1
```

That input makes the WHERE clause tautological and returns the full table in the JSON response.